**Q: Is "try cheap first, escalate if it fails" a real pattern with Claude, and can any workload use it?**

It's real, but it needs a usable failure signal: tests, a checker or a validator. Without one, you can't tell which tasks to escalate.

With a signal, run everything at low effort and re-run only the failures at a higher setting. In Anthropic's coding runs this cost a little over half as much as running everything at the higher setting, counting the failed cheap attempts, and it held that setting's pass rate or slightly beat it.

Adopt it for the saving, not for the small lift. Price in the checker and the doubled wall-clock time on failures, and confirm the result on your own eval, since the published figure is directional.